**Q: So say I type a short request for a landing page and give no style guidance at all. What does the Frontend Design plugin say Claude will do with that?**

The README of Anthropic's Frontend Design plugin answers this right after its example prompts: "Claude will choose a clear aesthetic direction and implement production code with meticulous attention to detail." That describes two things, picking a definite visual direction and writing production code for it. One of the README's examples, "Build a landing page for an AI security startup", is the kind of short request you describe: it names no style, which leaves the aesthetic direction for Claude to choose. This is the README's description of how the `frontend-design` plugin in the `claude-plugins-official` repository behaves.